Claude Tag, through which Slack users mention @Claude to give Claude a task, was in beta as of October 2, 2026. Anthropic's Claude changelog named two plans on which the beta was offered, Team and Enterprise, and pointed readers to the docs for access and settings. The same entry announced that Claude Tag had begun working in Slack group DMs.